Projects in Claude Code, a public beta feature, let Claude coordinate related work from one conversation by starting a thread for each task. Some organizations can't use the feature. These include organizations that have HIPAA enabled, Zero Data Retention, customer-managed encryption keys (CMEK), or certain custom data retention settings. Only some retention settings are excluded. An organization whose setting is one of them sees "Projects isn't available for organizations with a custom data retention period" on turning on the **Project coordinator** setting at **Organization settings > Projects**.